Oren, a product manager, has Claude Code open in his terminal and asks it to research thirty competitors at once by splitting the work among parallel helpers. He figures each helper gets its own allowance of web lookups, so the total shouldn't matter.

The allowance is shared. An interactive terminal session in Claude Code has a limit of 200 calls to WebSearch, the built-in tool that queries Anthropic's web search backend. Searches from the main conversation count against it, and so do searches from subagents, the helpers Claude spawns with their own context windows. A parallel research fan-out like Oren's draws on the same 200 calls as his own questions. If he expects to need more, he can set `CLAUDE_CODE_MAX_WEB_SEARCHES_PER_SESSION` to a positive whole number, such as `500`.